**Vector database**

A vector database is a specialized database optimized for storing, comparing and searching through long lists of numbers. In a RAG (retrieval-augmented generation) pipeline with Claude, it holds the normalized embeddings of the document chunks, meaning numerical representations of text scaled to a magnitude of 1.0. Storing them there is the third step of the pipeline. Later, when a user asks a question, the database is searched for the stored embedding closest to the query's embedding.